**`/claude-api user-profiles` and platform-specific ID placement**

`/claude-api user-profiles` has Claude Code add user profiles, which attribute Claude requests to end customers, to your code:

```
/claude-api user-profiles
```

What it writes follows each cloud platform's rule for where the user profile ID belongs, such as the request body on Amazon Bedrock. It stops at code. Accounts, projects and organizations are not linked by the subcommand, so any linking your platform requires is yours to complete.